# Design note: Claude Tag routines for an engineering channel

**Goal.** The team wants early diagnosis of new alerts and updates on one pull request, both delivered in Slack by Claude Tag routines, the standing jobs that Claude runs from a channel.

**Placement.** Both routines are created in the engineering channel, since a routine is set up where it should run. It draws on that channel's connections and has the same permissions as a request typed there. The alert routine needs a monitoring connection such as Datadog or PagerDuty, so the channel must have one.

**Alert investigation.**

```text
@Claude every two hours, check the alerting dashboard against its last state. For anything new, post when it started, what changed around then, and what to look at first.
```

Claude looks at the dashboard on the two-hour schedule and writes a first pass at diagnosis for anything new. A check that finds no change produces no post.

**Pull request tracking.**

```text
@Claude subscribe to PR #482 in acme/data-pipeline. Post here when CI finishes, a review lands, or it merges, and tag me if anything failed.
```

This subscription covers that single pull request as it moves through CI, review and merge.

**Where updates land.** The team already discusses the pull request in one thread, so the subscription is set up from inside it. A routine created in a thread usually reports there on each run, and the setup message should also ask Claude to report back in the thread to keep results together. Should updates begin appearing at the channel's top level, the fix is to disable the routine and set it up again from that thread.